**Got an event with `evaluated_permission: "deny"` and no `evaluation`. My parser crashed. Malformed?**

The event is valid. In Claude Managed Agents (beta), a tool use event's `evaluation` object names the permission policy that produced the outcome. If the agent names a tool that isn't enabled in the session, the server denies the call outright and never evaluates a policy. With no policy to report, the event has `evaluated_permission: "deny"` and leaves `evaluation` out.

Make the field optional in your parser. When you see this combination, compare the tool named in the event with the tools enabled for that session.